When output from the Claude API has to conform to a schema, the platform can enforce that schema. The mechanism involves compiling a grammar and caching it. Anthropic's name for the feature is structured outputs, and a developer configures it through the `output_config.format` setting.